**The Configure page for a Claude Tag channel**

The Configure page is the per-channel settings page for Claude Tag, which is Claude working in Slack channels on Team and Enterprise plans. Besides its two main levers, How Claude participates and Channel instructions, the page shows the channel's connections and allowed domains read-only, lets members add plugins, and lists the channel's routines. When an admin sets Channel member edits to Block, the whole page turns read-only for members, including How Claude participates. An assigned channel manager keeps three abilities: editing the instructions, editing the default model, and changing How Claude participates.